**Rolling back a colleague's plugin is not possible through the API**

An administrator who spots a bug in a plugin that an employee built for personal use cannot roll it back or push a corrected build with the Claude Enterprise Plugins API. Both requests come back as `403`, and only the owner can pick the served version, in claude.ai. What remains open is looking the plugin up, downloading its files and, if its marketplace is `manual`, deleting it. Plugins treated this way are member-owned and carry `owner.type` `user`.